**How to display the host's video with the Zoom Video SDK for Windows**

These steps follow the Windows API reference in the Zoom plugin for Claude, part of Anthropic's knowledge-work-plugins repository. Below, `sdk` is the `IZoomVideoSDK*` entry object and `hwnd` is the application's window handle (HWND).

1. Get the session. `sdk->getSessionInfo()` returns an `IZoomVideoSDKSession*`.
2. Choose a participant. The session's `getSessionHost()` returns the host and `getMyself()` returns the current user, each as an `IZoomVideoSDKUser*`. For all remote users, `getRemoteUsers()` returns an `IVideoSDKVector<IZoomVideoSDKUser*>*`.
3. Read the participant's details. `getUserName()` gives the display name, `getUserID()` the unique user ID, and `getVideoStatus()` a `ZoomVideoSDKVideoStatus` holding the video on/off state.
4. Take the canvas. `GetVideoCanvas()` returns an `IZoomVideoSDKCanvas*`, through which the SDK renders video directly to your HWND. The reference recommends the canvas for most apps.
5. Subscribe to start rendering, and unsubscribe to stop.

```cpp
IZoomVideoSDKSession* session = sdk->getSessionInfo();
IZoomVideoSDKUser* host = session->getSessionHost();
IZoomVideoSDKCanvas* canvas = host->GetVideoCanvas();

canvas->subscribeWithView(hwnd, aspect, resolution);
// later
canvas->unSubscribeWithView(hwnd);
```

The canvas also has `setAspectMode(aspect)` for changing the aspect ratio and `setResolution(resolution)` for changing the resolution. All four canvas methods return `ZoomVideoSDKErrors`.

An application that needs the raw YUV frames calls `GetVideoPipe()` on the user, which returns an `IZoomVideoSDKRawDataPipe*`. Shared content has the same pair of routes: `GetShareCanvas()` for an SDK-rendered share and `GetSharePipe()` for raw share frames.